325 seconds per call, sequential execution and a rerun after a process death are three behaviors to plan for when an SDK executes custom tools for Claude Managed Agents. The rerun applies to any tool that was in progress when the process died, which is why tools must be safe to repeat. The time limit can be changed in Go through `ToolTimeout`. With async tools or subagents, and tools that can overlap, raise `max_concurrent_calls`. All three behaviors belong to the session tool runner in the Python, TypeScript and Go SDKs.